**No PATCH or PUT for spend limits? How do I edit one?**

Send another POST. In the Spend Limits API for Claude Enterprise, `POST /v1/organizations/spend_limits` is an upsert keyed on the `(scope, period)` pair, meaning the user plus the recurring window (`monthly` is the only supported period). If that member already has an override for the period, it is overwritten in place, with no delete needed beforehand.

This Python SDK call raises an existing override to $900.00 in a USD organization, or creates one if none exists:

```python
import anthropic

client = anthropic.Anthropic()

client.beta.organization.spend_limits.set(
    scope={"type": "user", "user_id": "user_01AbCdEfGh"}, amount="90000"
)
```

It needs an Enterprise Admin API key with the `write:spend_limits` scope.